Once in any 30-day period is the most often a platform should give an Enterprise Frontier Safeguards (EFS) end customer on Amazon Bedrock a different identity with Anthropic, and ideally it never does. Such a change means repeating the full onboarding and creating a fresh Bedrock project too, because the existing linked project can't be reassigned. The identity in question is the end customer's user profile.